**Q: I built a big schema for my Claude Agent SDK agent, with objects nested several levels down and nearly every field required, figuring more detail gives better results. Now structured output keeps failing. Is the size a problem?**

It can be. In the Claude Agent SDK, deeply nested schemas with many required fields are harder for the agent to satisfy, and a schema that is too complex for the task is one of the typical causes of structured output failure. Keep the schema you pass through `outputFormat` (TypeScript) or `output_format` (Python) focused. Begin with a simple shape, then add nesting and required fields as you find you need them. Before you rewrite anything, read the `errors` list on the error result message to confirm that validation failures were the cause, since a model-fallback retraction ends in the same error.